A QA tester spent an afternoon writing custom instructions for her desktop agent. She plans to start a fresh container tomorrow and doesn't want to retype the instructions or her key.

The container for the Anthropic Computer Use Demo (anthropics/claude-quickstarts) stores settings such as the API key and the custom system prompt in `~/.anthropic/`. Mounting that directory from the host persists those settings between container runs. The flag to include in `docker run` is:

```bash
-v $HOME/.anthropic:/home/computeruse/.anthropic
```

It links the `.anthropic` folder in her home directory to `/home/computeruse/.anthropic` inside the container. The README's Claude API command and both of its Bedrock commands already contain this mount. Its Vertex example does not list it, so she should check that her own command has the flag before she relies on it.